**Linked billing is for customer-directed usage**

Linked billing may be applied only to usage that a customer directs you to make, which means the Claude usage that the customer and their users cause in your product. Your own usage doesn't qualify. Testing, evaluations, and work done for other customers are examples that must stay off that customer's account. The Claude API has no way to check this, so compliance rests with you as the app's operator. The feature is a beta within Claude Platform OAuth.